Pro accounts calling the main Zoom REST API may send 30 Light requests per second, 20 Medium requests per second and 10 Heavy requests per second, according to the Zoom Plugin's rate-limits reference. Resource-Intensive endpoints, the fourth category, allow 10 requests per minute. Heavy and Resource-Intensive requests also count against one combined daily limit of 30,000. The Zoom Plugin is a partner-built Claude plugin in Anthropic's knowledge-work-plugins repository.